For Claude Opus 4.8 to take over whenever Claude Fable 5.2 declines a request, a Python application uses the beta messages endpoint, puts `"server-side-fallback-2026-07-01"` in `betas`, and names the backup model in `fallbacks`. That enables the Claude API's server-side refusal fallbacks. This does not work in the Batches API or on Amazon Bedrock, Vertex AI or Microsoft Foundry, and support is not listed for Claude Platform on AWS.

```python
import anthropic

client = anthropic.Anthropic()
response = client.beta.messages.create(
    betas=["server-side-fallback-2026-07-01"],
    model="claude-fable-5-2",
    fallbacks=[{"model": "claude-opus-4-8"}],
    max_tokens=16000,
    messages=[{"role": "user", "content": "Summarize this document"}],
)
```